A freshly created workspace is the test for whether a Claude Platform organization is ready to split traffic by workspace for zero data retention (ZDR). Open platform.claude.com/data-controls/retention and read that workspace's setting. Organizations without Legacy ZDR have standard data retention on their workspaces, and accepting the Platform Zero Data Retention terms won't alter that by itself. The Anthropic account team is who to ask about Legacy ZDR, and the time to ask is before traffic is separated.